The `bundle_repositories` JSON object describes a Claude Tag Bundle's GitHub repositories in four fields: `type`, `bundle_id`, `repositories` (the write access list) and `read_only_repositories` (the read-only list). The Claude Tag API, in beta for Claude Enterprise organizations only, returns it when you read the lists. An update returns the same shape, showing both lists as they stand after the change.

```json
{
  "type": "bundle_repositories",
  "bundle_id": "capp_011CZkZjLP1cWxj5EtMmdgbq",
  "repositories": ["acme-labs/*", "acme/api"],
  "read_only_repositories": ["acme/docs"]
}
```